On `claude-opus-4-6`, the Claude API ID for Claude Opus 4.6, interleaved thinking comes from adaptive thinking alone. Interleaved thinking is reasoning between tool calls about each tool result. The model also accepts legacy manual extended thinking (`type: "enabled"` with `budget_tokens`), but that mode does not interleave on it, and Claude Opus 4.6 is not one of the models where the `interleaved-thinking-2025-05-14` beta header works. Thinking is off by default on this model, so a request has to ask for it:

```python
thinking={"type": "adaptive"}
```